`apply_change` is the step that puts a merchant agent's proposed change into effect in Anthropic's "A guide to the anatomy of effective commerce agents" (September 2, 2026). Every write tool produces a staged change with a server-generated ID, and `apply_change` succeeds only for IDs approved through a real surface: a button in the operator's portal, a confirmation in the CLI, or the platform's own tool-approval prompt when the agent runs on Managed Agents. Guardrails are re-checked at apply time against current limits, not those in force at staging, and approval routes through the business's existing maker-checker flow.